**From prompt to downloadable workbook in three moves**

Getting a spreadsheet file out of Claude takes a Messages API request with an Agent Skill and the code execution tool, then a pass over the response to collect file IDs, then a Files API download for each ID. The opening call in the Python SDK:

```python
client = anthropic.Anthropic()

response = client.messages.create(
    model="claude-opus-5-6",
    max_tokens=4096,
    container={
        "skills": [{"type": "anthropic", "skill_id": "xlsx", "version": "latest"}]
    },
    messages=[
        {"role": "user", "content": "Create an Excel file that tracks monthly expenses"}
    ],
    tools=[{"type": "code_execution_20250825", "name": "code_execution"}],
)
```

The Skill that builds the workbook is Anthropic's pre-built `xlsx` Skill.